During a code freeze at a pharmacy-shelf labeling company, a manager asks how much work an upgrade to Claude Opus 5.6 would be. The developer cannot touch the repository this week but needs a real list of problems.

Claude can produce that list through the `/claude-api` command, with no edits:

```text
/claude-api list what breaks moving to claude-opus-5-6. Don't edit code.
```

Once the freeze lifts, a second command has Claude carry out the move:

```text
/claude-api migrate this project to claude-opus-5-6
```

The same command handles two related jobs. One updates the project's prompts for the model, and the other builds a small new app:

```text
/claude-api update this project's prompts for claude-opus-5-6. Only fix behavior that I confirm.
```

```text
/claude-api build a small app that uses claude-opus-5-6
```